**I've used a few Claude plugins, and my understanding is that Revolut X splits market data across separate tools, one for candles, one for the order book and so on. Have I got that right?**

You have. The Revolut X plugin for Claude lists six market-data tools:

```
revx_get_currencies
revx_get_pairs
revx_get_tickers
revx_get_candles
revx_get_order_book
revx_get_all_trades
```

Candles have `revx_get_candles` and the order book has `revx_get_order_book`, as you expected, and tickers have `revx_get_tickers`. The remaining three are `revx_get_currencies`, `revx_get_pairs` and `revx_get_all_trades`. Together the six serve the live market data that the plugin's listing describes: the market catalog, tickers, candles, order-book depth and public trades.